Create Action URL is an endpoint of the Claude API, called as `POST /v1/user_profiles/{user_profile_id}/action_urls`. It creates a link that sends the end customer of a user profile to the Verification Portal. The path names the user profile, and the request body names the action that the person who opens the link takes. The response carries the link in its `url` field, along with the time at which the link stops working.